**Q: I'm curious about something! "Quantum" can mean a few different things. When I send a question to Claude through Vertex AI, how does it figure out which one I mean?**

Two processing stages handle this. In the embedding stage, Claude converts each token (a chunk of your input text) into an embedding, a long list of numbers such as -0.34 and 0.87. You can think of it as a number-based definition representing all possible meanings of that word.

Next comes contextualization, where each embedding is adjusted based on its neighbors to highlight the meaning that makes most sense. "Quantum" could refer to physics, to computing, or just to something very small, and the surrounding words clarify which sense is intended.